**How stable is Sign in with Claude, and which terms apply?**

*We're tempted to make it the only login for next month's launch.*

Weigh its status first. Signing in with Claude is a Beta Service, which means prerelease software, and it might not be suitable for production use. While the beta lasts, its endpoints, parameters, and behavior can all change, so code written against `auth.claude.com` today may need updates.

As for terms, it's provided under your agreement with Anthropic, for example the Commercial Terms of Service (https://www.anthropic.com/legal/commercial-terms), together with the Service Specific Terms (https://www.anthropic.com/legal/service-specific-terms). Read both before making it the sole login for a production launch.